**Why a zero data retention account has no option to join**

An admin whose account is on Anthropic's zero data retention agreement may look through the account's settings for a way to share Claude Code sessions with Anthropic and find nothing. The absence is expected. Accounts under that agreement are ineligible for the Development Partner Program, Anthropic's optional session-sharing program, so they are not shown the choice to join it.